Marisol designs characters for a desk pet that pairs with Claude on Windows. Her working folder has a messy name left over from exporting, and she wants the pet's firmware to receive the character's proper name, bufo, without renaming the folder each time.

In the folder push part of the Hardware Buddy BLE protocol (REFERENCE.md in anthropics/claude-desktop-buddy), the desktop opens each transfer with a `char_begin` command that carries a `name`. By default, `char_begin.name` is whatever the dropped folder is called. There is one exception: if the folder contains a `manifest.json` with a `"name"` field, that value wins.

Marisol adds a `manifest.json` whose `"name"` field is `bufo`, and the transfer then opens like this:

```
{"cmd":"char_begin","name":"bufo","total":184320}
```

A folder with no `manifest.json`, or one whose manifest lacks a `"name"` field, is announced under the folder's own name.